**`claude mcp login` isn't using the proxy I put in my repo's project settings. Does MCP sign-in skip proxies altogether?**

No, the sign-in does honor them. When you sign in to a remote MCP (Model Context Protocol) server, Claude Code applies your proxy, Certificate Authority (CA), and client certificate variables to the sign-in requests it sends. The problem is where you defined them. For the `claude mcp login` command, project settings and local settings are the wrong place. Use one of these three locations:

- your shell environment
- `~/.claude/settings.json`
- a managed settings file

For example, export the proxy in the shell before running `claude mcp login`:

```bash
export HTTPS_PROXY=https://proxy.example.com:8080
```